A `message` entry in `usage.iterations` stands for a model that declined when a fallback model goes on to answer under server-side fallback, the Claude API beta that retries refusals on another model. Each declining model gets such an entry, and a `fallback_message` entry follows them. `content` mirrors this with one `fallback` block per model that declined. An attempt that runs server tools adds more than one entry. When every model declines, the iterations follow the same pattern, there is one `fallback` block for each handover, and `stop_reason` is `refusal`.